**Q: Do I have to open a browser to set up a cloud scheduled task for Claude Code, or can I do it from my terminal?**

Either works. On the web, go to claude.ai/code/routines (the address uses the feature's former name, routines). There you name the task, write instructions for what Claude should do in each session, select a repository and pick a trigger.

From inside Claude Code, run the `/schedule` command followed by a plain-language description of the job:

```
/schedule daily dependency audit at 9am
```

Both entry points create the same kind of thing, a saved job that runs on Anthropic's infrastructure, so use whichever suits your workflow. Cloud scheduled tasks are a research preview, and their behavior and limits may shift.